**We lost the refresh token in a storage mishap. Does the connection now count as one without a refresh token, so no unlink?**

It doesn't. In Linked billing (Claude Platform OAuth, beta), what matters is what the customer approved. If they approved `offline_access`, the active connection has a refresh token, and that's still true when your copy is gone. To link such a customer again, unlink them first and then have them approve again.

Approving again without an unlink is the route only for connections where `offline_access` wasn't approved. Plan for a gap as well: billing through the connection stops from the unlink until your new code exchange succeeds.